**Screening features yourself before PHI is sent**

With HIPAA readiness enabled, deciding where protected health information (PHI) may go is the developer's job rather than the Claude API's. A `400` error might refuse an ineligible feature, but the API shouldn't be relied on to block it unless the Details column of the feature eligibility table states something different. The advisor tool, the MCP connector and the Files API are all examples of features that PHI must avoid. Each carries the value that marks a feature as not eligible under an arrangement: "No", here in the HIPAA column.